# Troubleshooting: Missing Names and Emails in `user_cost_report`

These entries apply to the legacy Claude Enterprise endpoint `GET /v1/organizations/analytics/user_cost_report` (API key with the `read:analytics` scope). Every row has an `actor` of type `"user_actor"` with four further fields: `user_id`, `email_address`, `name` and `deleted`.

**Symptom: `deleted` is true, yet the account was never deleted.**
The flag covers two situations. Either the account has been deleted, or the user is no longer a member of the organization or its associated organizations, for example after a membership removal or deprovisioning through your identity provider. The tagged `user_id` remains populated in both cases, so use it for reconciliation.

**Symptom: `email_address` is null.**
Three causes are possible: the account was deleted, the row belongs to a system-minted service account with no person's mailbox behind it (check `name`), or the address was withheld for someone who is no longer a member. Leaving the organization does not always remove the address, since most former members still have one in the report.

**Symptom: `name` reads `"Deleted User"`.**
The account itself was deleted, or the user is a former member and your organization has chosen to hide the names of removed users.

**Symptom: `name` is null.**
The user may never have set a name. A removed user whose `email_address` is withheld also has a null name. Apart from that case and the hidden-names case, removed users keep their names. Service account rows may be null here too.

**Symptom: a row is named `"Claude Security"`.**
System-minted service accounts can show their service name in `name`. Such a row is expected and does not represent a person.